**Checking which scan size limits a device uses**

*Q: How can I tell whether a given laptop got the larger or the smaller skill limits? Claude Desktop on third-party (3P).*

Generate a diagnostic report on that device, which must have skill scanning turned on:

1. Go to **Help > Troubleshooting > Generate Diagnostic Report**.
2. Click **Export to file**.
3. Open the saved `.zip` file, and inside it open `skills.txt`.
4. Find the line that begins with this text:

```
Scan size limits in force:
```

That line lists both limits, and the values are in bytes. It is a direct way to confirm the outcome after you change your model list, since the limits depend on which models the list contains.